**Incident review: a dependency bump breaks the Claude proxy on Node.js 24**

*What happened.* A Node.js 24 worker calls the Claude API with the Anthropic TypeScript SDK (`@anthropic-ai/sdk`) and sends its traffic through a proxy. An automated update moved `undici`, the package that supplies `ProxyAgent`, from version 7 to version 8, and the proxy setup stopped working.

*Cause.* The SDK uses the built-in `fetch`. On Node.js 22 and 24, that `fetch` and the `ProxyAgent` of `undici` 8 don't work together.

*Fix.* We ran `npm install undici@7` and left the client code as it was:

```typescript
import * as undici from "undici";

const proxyAgent = new undici.ProxyAgent("http://localhost:8888");
const client = new Anthropic({
  fetchOptions: {
    dispatcher: proxyAgent
  }
});
```

*First false lead.* One engineer tried renaming `dispatcher` to `proxy`. The key inside `fetchOptions` is specific to the runtime: `proxy` holds a URL string on Bun, `client` holds the result of `Deno.createHttpClient` on Deno, and `dispatcher` is the Node.js key.

*Second false lead.* We searched for calls that carry their own `fetchOptions`. That object sets `RequestInit` options while leaving the `fetch` function in place, and it is accepted both by the constructor and by an individual request, where the request's values win. No call had one.

*What slowed us down.* The worker logs through pino, and setting the SDK's `logLevel` to `"debug"` showed nothing new. Pino applies its own level after the SDK's filter, and its default of `"info"` hides debug messages. Creating the logger with `pino({ level: "debug" })` let them through, although pino printed the message text alone, without headers or bodies.

*Follow-up.* `undici` stays at version 7 for as long as the worker runs on Node.js 22 or 24.